# "Where Did My Report Go?" A Pairing Conversation

Two engineers were pairing on a TypeScript script for Claude Managed Agents, using the SDK's `client.beta` calls.

**Priya:** The agent was supposed to write a report to `/mnt/session/outputs/`. I saw `session.status_idle`, listed the files immediately, and got nothing back. Did it skip the work?

**Marek:** You can't tell yet. Output files need roughly 1-3 seconds of indexing after that event before `files.list` shows them. When the list is empty, try it once or twice more.

**Priya:** Let me confirm the call itself is right.

```typescript
const files = await client.beta.files.list({
  scope_id: session.id,
  betas: ["managed-agents-2026-04-01"],
});
```

**Marek:** It is. `scope_id` takes the session ID, and `betas` carries `managed-agents-2026-04-01`. From there you pass each file's ID to `client.beta.files.download`.

**Priya:** The second attempt returned two entries, but I expected one. The extra one is the CSV I mounted when I created the session.

**Marek:** That's normal. A session-scoped list holds both the agent's outputs and the inputs you mounted, so begin the loop with a check on `downloadable`:

```typescript
for (const f of files.data) {
  if (!f.downloadable) continue;
  const resp = await client.beta.files.download(f.id);
  // read and save the bytes here, naming the file by f.id
}
```

**Priya:** And if I want to look at the session itself, apart from its files?

**Marek:** Retrieve it by ID, then read two fields:

```typescript
const details = await client.beta.sessions.retrieve("sesn_011CZxAbc123Def456");
console.log(details.status, details.usage);
```

**Priya:** I don't always have the ID handy.

**Marek:** Then call `client.beta.sessions.list()`. It works with no arguments and lists your sessions.